**When the Small Business plugin's lead triage finds call times, it puts the meeting on my calendar for me, right?**

It does not, according to the happy-path example of the lead-triage skill in Anthropic's Small Business plugin. The calendar proposal there lists open 30-minute slots across the next 2 business days and creates no events. Choosing a slot and booking it is left to the owner. The sample proposal for the lead Sarah Chen looks like this:

```
Open 30-min slots (next 2 business days):
  • Thu Apr 25 · 10:00–10:30 AM
  • Thu Apr 25 · 2:00–2:30 PM
  • Fri Apr 26 · 9:00–9:30 AM

No events created — pick one and book it directly.
```